**What would one Claude Managed Agents definition look like with shell commands reviewed by us, web access off, and everything else, GitHub MCP included, left to the server?**

Permission policies can be mixed. Set `auto` (server evaluation of each call) as each toolset's default and override `bash` with `always_ask`:

```json
{
  "name": "Ops Agent",
  "model": "claude-opus-5-6",
  "mcp_servers": [{ "type": "url", "name": "github", "url": "https://mcp.example.com/github" }],
  "tools": [
    {
      "type": "agent_toolset_20260401",
      "default_config": { "permission_policy": { "type": "auto" } },
      "configs": [
        { "name": "bash", "permission_policy": { "type": "always_ask" } },
        { "name": "web_fetch", "enabled": false },
        { "name": "web_search", "enabled": false }
      ]
    },
    {
      "type": "mcp_toolset",
      "mcp_server_name": "github",
      "default_config": { "permission_policy": { "type": "auto" } }
    }
  ]
}
```

Consider the MCP entry carefully. On an `mcp_toolset`, `auto` lets calls to a third-party service run with no one reviewing them, so stay on the `always_ask` default unless fewer approvals are what you want.